Anthropic's zero data retention (ZDR) eligibility list, which a company uses to check whether its customers ("end customers") qualify for ZDR, is fetched through beta API requests that work only on the Claude API. A company serving Claude through a cloud platform sends those requests from its organization on the Claude API. One download per list version is what's needed; the file is not fetched again for each end customer. Where the API isn't an option, the company's Anthropic account team can send the list as a file, and the company should request the version's ID along with it.